Keyword matching written in-house decides which of a city-services chatbot's many tools get sent to Claude on each turn, covering bin collection, parking permits, pothole reports and more. The developer wants Claude to search the tools itself, and drafts `new ToolUnion(new ToolSearchToolRegex20251119())` by copying the pattern of the memory tool, which is created with empty parentheses.

Tool search is the right Claude API feature, but that draft is incomplete. In the C# SDK, `ToolSearchToolRegex20251119` needs its `Type` set explicitly, using `ToolSearchToolRegex20251119Type`:

```csharp
Tools = [new ToolUnion(new ToolSearchToolRegex20251119
{
    Type = ToolSearchToolRegex20251119Type.ToolSearchToolRegex20251119
})],
```

The `ToolUnion` wrapper in the draft was correct and stays. Tool search is non-beta, so the chatbot keeps calling `client.Messages.Create` with types from `Anthropic.Models.Messages`.